**Q: Can a Claude API Workspace be encrypted with our own key? I'd like to try it with a test key first and swap in the real one afterward.**

Your own key is possible, but swapping isn't. The Update Workspace endpoint (`POST /v1/organizations/workspaces/{workspace_id}`) accepts `external_key_id`, the ID of a customer-managed encryption key (CMEK) configuration. You create that configuration with the External Keys API, and CMEK must be enabled for your organization before the field can be set. Once it is set, data stored for the Workspace is encrypted with the referenced key.

The field is write-once. After a key is attached to a Workspace, it can be neither detached nor replaced, so attach the key you intend to keep.

```json
{"external_key_id": "ekey_01SDCCSbTxrXDpWc1phhtcfK"}
```